**Q: Order of steps in vendor-ai-review once the profile is loaded?**

In Anthropic's anthropics/claude-for-legal repository, the vendor-ai-review skill of the ai-governance-legal plugin has Claude proceed in this order after reading the team's practice profile. First, it confirms the document type: an AI addendum, the AI provisions of a main agreement, or terms of service. Second, it reviews the document term by term. Third, if a DPA (the document governing data protection obligations) exists but no AI addendum does, it runs an AI addendum gap check. Fourth, it compares the vendor's terms with the team's AI policy for consistency, using the same profile file. The gap check is conditional, so it applies only when a DPA is present and the AI addendum is missing.